**My customer sees an IAM policy called `anthropic-verify` in the bucket setup for Claude's Enterprise Frontier Safeguards. What is it for?**

That policy belongs to the verify role, which exists for "Test setup" and the checks that come later. In the Enterprise Frontier Safeguards (EFS) Amazon S3 Terraform file for a customer-held bucket, its write and delete rights cover only two probe prefixes, `verify/*` and `safeguards-data/verify/*`. The `ProbeUnderVerifyPrefix` statement allows five actions there:

- `s3:PutObject`
- `s3:GetObject`
- `s3:GetObjectVersion`
- `s3:DeleteObject`
- `s3:DeleteObjectVersion`

A second statement, `ListVerifyVersions`, allows `s3:ListBucketVersions` for those two prefixes. `ReadBucketConfiguration` lets the role read how the bucket is configured.